**When the server's tool list is outside your control**

A Model Context Protocol (MCP) server's operator can add tools, and Claude Managed Agents (beta) enables all exposed tools by default. If you want to review additions first, or to hand the agent just a small part of a large catalog, reverse that default and list what is wanted:

```json
{
  "type": "mcp_toolset",
  "mcp_server_name": "github",
  "default_config": { "enabled": false },
  "configs": [
    { "name": "list_issues", "enabled": true },
    { "name": "add_issue_comment", "enabled": true }
  ]
}
```

The reversal is `default_config.enabled` set to `false` on the `mcp_toolset`, and the chosen tools are the `configs` entries.